A cleanup job at a hardware manufacturer removes a claude.ai project from its internal catalog whenever a tag request returns `404`. An engineer complains that her project vanished from the catalog although she opened it this morning on her registered laptop.

The likely cause is trusted-device protection. A project in the new projects experience can be protected so that people can use it only on a device that they registered as trusted. An Admin API key isn't tied to a device, so requests to the project tag endpoints (beta) for such a project's tags return the same `404` error as for a deleted project.

The protected project keeps its tags. No API shows which projects are protected, so the job can't confirm the cause with a lookup. It should stop treating `404` as proof of deletion and flag those projects for a person to check.